`skills/oauth/references/classic-scopes.md` is a reference file in the Zoom plugin, which lives at `partner-built/zoom-plugin` in Anthropic's knowledge-work-plugins GitHub repository. Titled "Classic OAuth Scopes", it lists Zoom's classic OAuth scopes, the named permissions that an app requests, together with the APIs associated with each one. The file credits its content to https://developers.zoom.us/docs/integrations/oauth-scopes/. Its Zoom Events group includes, among others, scopes for exhibitors, files, hubs, registrants, reports, sessions, speakers and ticket types.